**Decision guide: `strict: true` or `input_examples` for Claude API tools**

Bad tool arguments on the Claude API have two main remedies. Setting `strict: true` on a tool turns on strict mode, which works with a supported subset of JSON Schema. Adding `input_examples` gives Claude sample inputs. Choose by symptom.

**Do calls contain a parameter that your schema lacks?** This is likely over-generation in the absence of strict mode. Turn on `strict: true` if the schema fits the supported subset.

**Are the parameter types wrong?** The schema is probably ambiguous. Either remedy applies: strict mode for a schema within the subset, or `input_examples`.

**Do values fall outside an enum (the list of permitted values)?** Suspect that strict mode is off or that the enum has too many entries. Shrink it, or demonstrate valid choices through `input_examples`.

**Does the strict tool use a regex `pattern`?** Check it, because two request-time errors come from patterns. In the messages below, `...` stands for varying text.

| Message | What the pattern contains | Action |
| --- | --- | --- |
| `Unsupported regex feature in pattern field: ...` | A feature strict mode can't compile, for example a backreference, a word boundary or a large `{n,m}` range | Simplify the pattern |
| `Invalid regex in pattern field: ...` | A lookahead, a lookbehind or a syntax error | Remove the lookahead or lookbehind and correct the syntax |

The wording of the message identifies the group. A word boundary belongs under "Unsupported regex feature", whereas a lookahead belongs under "Invalid regex".